A podcast producer records interviews on Zoom. Sometimes a whole session is a false start and should go entirely; at other times she wants to drop one file from a session and keep the rest. Her engineer needs to know whether those are different calls.

They are, according to the REST API recordings reference in the Zoom plugin from Anthropic's knowledge-work-plugins repository. The first request deletes a Zoom meeting's cloud recordings:

```bash
DELETE /meetings/{meetingId}/recordings
```

Adding a recording identifier to the path deletes a single recording file:

```bash
DELETE /meetings/{meetingId}/recordings/{recordingId}
```

The engineer uses the shorter path for false starts and the longer one, with `{recordingId}` filled in, when only one file should be removed. Deleting recordings requires the `recording:write` scope.